**Create skills in Enterprise custom roles**

**Create skills** is an item that a custom role on the Claude Enterprise plan can include, and it controls whether a member can upload a custom skill in claude.ai or the Claude desktop app. A member who has custom roles needs at least one of them to include it. If none does, the upload choice is missing, and the member should ask an Owner to change the setting. Skills must also be turned on, and the organization's **User-created skills** or **Members can create plugins** toggle must be on.